# `AgentDefinition.skills` (Python Agent SDK)

`skills` is an optional field on `AgentDefinition`, the Python Agent SDK's subagent dataclass. It is a list of skill names to preload into the agent's context at startup. The list does not restrict access: skills that are not listed remain invocable through the Skill tool.

```python
from claude_agent_sdk import AgentDefinition

reviewer = AgentDefinition(
    description="Reviews code changes",
    prompt="You are a code reviewer. Report issues in the diff.",
    skills=["review-checklist"],  # example skill name
)
```